**Q: Our tenant administrator sees a credit panel on the Claude for Government Analytics page, but I own the organization and don't. Why?**

Two conditions decide it. First, the credit panel exists only in the **Self-managed tiers** view. Second, it appears if your organization manages its billing account or is the only organization on that account. Tenant administrators see it either way, which explains the difference if your organization shares an account that it doesn't manage.

When the panel is visible, it displays **Credits remaining** for the account your organization draws from. Under that figure, it shows how much was used and how much expired.